**Four ways a batched request can finish**

Requests submitted together through the Message Batches API of the Claude API are handled independently, so one Message Batch can hold a mix of outcomes. After processing has ended, every Messages request in the batch carries a result, and that result has one of four types.

The first type, `succeeded`, marks a request that went through. The result includes the message that Claude produced.

An `errored` result marks a request that ran into an error, so no message was created. Invalid requests and internal server errors are both possible causes. The details sit in `result.error`, which follows the API's standard error shape. These requests are not billed.

The last two types describe requests that never reached the model. A request is `canceled` when the user canceled the batch before the request could be sent. A request is `expired` when the batch hit its 24-hour expiration before the request could be sent. Neither type is billed.

The batch object summarizes these outcomes in `request_counts`, which has one counter per result type plus a `processing` counter for unfinished requests. Consider a batch of 1,000 product description requests that ends with these counts:

```json
{"processing": 0, "succeeded": 940, "errored": 15, "canceled": 0, "expired": 45}
```

The batch produced 940 messages. Fifteen requests failed, and the `result.error` of each one holds the error. Another 45 requests had not been sent to the model when the 24 hours ran out. The 60 requests that are `errored` or `expired` carry no charge.